API version `2026-10-21` of the Claude API changes how many credentials an SDK client can carry. In the major versions built for it, including the C# SDK v13, the Go SDK v2 and the Java SDK v3, a client holds exactly one credential. The reason is that an API key and an authentication token now travel in the same header. The previous majors (C# v12, Go v1, Java v2) sent the key and the token together, each in its own header, whenever a client had both.